**Porting guide: moving a workspace tool to another language or cloud**

An internal Python tool creates and inventories Claude Platform workspaces through the Admin API. It expects an Admin API key in `ANTHROPIC_API_KEY`:

```python
import anthropic

client = anthropic.Anthropic()

created = client.organization.workspaces.create(name="Staging")
print(created.id, created.name)

active = client.organization.workspaces.list(limit=10, include_archived=False)
for workspace in active:
    print(f"{workspace.id}: {workspace.name}")
```

The `create` call hands back the new workspace with its `id` and `name`. Before porting, note what the loop does. In Python the iterator keeps fetching pages until none remain, so an organization with 42 matching workspaces prints 42 lines. The value 10 is a page size and not a ceiling on results, and a port meant to match this tool must produce the full list as well.

**Changing language.** The Anthropic SDKs place the workspace endpoints in the same logical spot, spelled by each language's conventions:

| SDK language | Entry point |
|---|---|
| Python | `client.organization.workspaces` |
| C#, Go | `client.Organization.Workspaces` |
| Java, Rust | `client.organization().workspaces()` |
| PHP | `$client->organization->workspaces` |

**Changing platform.** Directly on the Claude API, the tool can use a Console Admin API key, an `org:admin` access token, or a personal or service account key scoped to the organization. If it is pointed at Claude Models on Google Cloud (Anthropic managed) or Claude Platform on AWS, two settings change together: the base URL becomes the platform's own, and the platform's credentials replace those three options. Keep both values in configuration so that one codebase can serve each deployment.